# Hold or tap: choosing a voice dictation mode in Claude Code

Voice dictation in Claude Code is off until you turn it on, because the `voice` setting is unset by default. It also requires a claude.ai account. Running `/voice` makes Claude Code write the `voice` object for you, or you can add it by hand to any settings file: user, project, local or managed.

The object has three fields: the Booleans `enabled` and `autoSubmit`, and `mode`, which decides how the dictation key behaves.

**Pick `"hold"` if you want push-to-talk.** You keep the dictation key down while speaking and release it to stop. This is also what Claude Code uses when `enabled` is `true` and `mode` is left out.

**Add `autoSubmit` to hold mode if releasing the key should send the prompt.**

```json
{
  "voice": {
    "enabled": true,
    "mode": "hold",
    "autoSubmit": true
  }
}
```

**Pick `"tap"` if you would rather not keep a key pressed.** One tap starts recording and a second tap sends. `autoSubmit` applies in hold mode only, so it has no place here.

```json
{
  "voice": {
    "enabled": true,
    "mode": "tap"
  }
}
```

**Skip `voiceEnabled` in new configurations.** This older single Boolean has been deprecated since v2.1.92, when the `voice` object replaced it. Claude Code still reads it so that older settings files keep working, and `voiceEnabled: true` turns dictation on when you're logged in with a claude.ai account and your organization's policy allows voice. If a configuration sets both keys, `voice.enabled` is the one that applies.